**I put `processWrapper` in my own Claude Code user settings for Claude Desktop on 3P. That should be enough, right?**

No, user settings are the wrong place. The corporate launcher that starts Code sessions has to be named where the session runs.

For a session on a macOS or Linux device, name it in that device's Claude Code managed settings. Neither server-managed settings nor the user's own settings count.

For a session on a macOS or Linux host over SSH, name it on the host, in its Claude Code `managed-settings.json` file or `managed-settings.d` folder, and not in a configuration profile. This applies whichever device connects, Windows included. Claude Desktop's configuration on the device also needs `claudeCodeProcessWrapperEnabled` set to `true`.